**`data` and `next_page` in a List Review Cases response**

`data` and `next_page` are the two top-level fields of the JSON object that the Claude API's beta List Review Cases endpoint (`GET /v1/compliance/review/cases`) returns with status 200. `data` is an array of review case objects, each a case that Anthropic sent about flagged messages. `next_page` is the pagination cursor: a string while more pages remain, and null on the last page. A page can be short or empty while the cursor is set.

```json
{
  "data": [],
  "next_page": "next_page"
}
```